**Remove from bundle** is a row-menu option on a Claude Tag bundle's page, available for a workspace or a channel. It stops the bundle's access from applying in that part of Slack. The alternative is to turn off that place's switch under **Where it applies** on the same page. Whichever method is used, the admin then selects **Save changes**.